**`usage.output_tokens_details`, mid-conversation system blocks and `system.message` events**

`usage.output_tokens_details` was added to the Anthropic Python SDK in version 0.105.0 on 2026-05-28. That release also added mid-conversation system blocks, custom file size caps and the `claude-opus-4-8` model. `system.message` streaming events gained client support later, in version 0.112.0, released on 2026-06-24.